Halfway through the billing cycle, a marketing director's team changes: one copywriter leaves and two analysts join. She administers the company's Claude Team plan and expects money back for the person who left and a higher bill next cycle for the newcomers.

Neither expectation matches how the Team plan bills. Removing a member doesn't generate a credit or a refund. The seat stays on the plan and becomes available to assign to someone else. Adding members or upgrading seats during the billing cycle is charged immediately at the prorated amount, without waiting for the next cycle.

She can remove the copywriter and assign the freed seat to one of the analysts. For the second analyst, who needs an added seat, she should expect a prorated charge on the payment method right away.